# Design note: a per-member skill dashboard on the Claude API

**Goal.** The dashboard shows, for each member and skill, how often the skill ran and how much overage it was associated with. Data comes from the beta Get Skill Usage endpoint, `GET /v1/organizations/analytics/skills`, which requires a Claude Enterprise plan and a `read:analytics` API key. The query uses `group_by[]=user_id` with `starting_date` and `ending_date`.

**Layout.** Each `BetaAnalyticsSkillActivity` row in the `data` array has one metric object per product, so the detail view gets four panels: `chat_metrics` (claude.ai), `claude_code_metrics`, `cowork_metrics` and `office_metrics`. The Office Agent panel has four tabs that match its `excel`, `outlook`, `powerpoint` and `word` objects.

**Usage column.** The table shows `invocation_count`, the total number of times a skill was invoked; `distinct_user_count` answers a different question, how many users. Invocations are addable across days and date-range rollup mode delivers the sum, so the client does no arithmetic. The cell reads "not reported" on null, which occurs when invocation reporting is not enabled for the organization.

**Spend column.** Grouping by `user_id` makes each row's `estimated_overage_spend` that member's own attributed spend. The heading says "estimated overage" because the value is an estimate and not a billing number. It covers overage only, so a busy member whose usage fits within included seat allowances shows $0. A tooltip explains the method: Claude Code, Cowork and Office Agent spend is attributed at request level, whereas claude.ai chat spend is approximated proportionally to skill-invoking messages.

**Totals.** Per-skill totals come from a separate ungrouped request. Under `group_by[]` or `filter[]`, both `estimated_overage_spend` and `attributed_list_price` (the list-price value of attributed requests) can total less than the ungrouped value for the same skill and dates, since spend attributed to a member–skill pair with no counted usage on that day is dropped from those cuts.